Omar took over marketing at a regional furniture chain last month. He has been told to produce writing guidelines for the company, but his predecessor left no index, and he has no idea where past messaging documents, call transcripts or design files were stored.

The `discover-brand` agent in the Brand Voice plugin, listed in the Claude marketplace, is meant for this case: a user wants to build brand guidelines but doesn't know where the materials are. The agent autonomously searches enterprise platforms to discover brand-related documents, transcripts and design assets. Those three kinds of material are the ones Omar cannot locate. Building the guidelines is a separate step in Brand Voice, and its `/generate-guidelines` command accepts documents, transcripts, discovery reports, or any combination of them.